The Mobile app restriction setting (Claude Team and Enterprise plans) is applied to a whole organization in three steps. Go to Organization settings > Capabilities > Claude mobile apps, select an option under Mobile app restriction, and confirm the change if it adds a restriction or makes one stricter. The choice applies to every user, owners included, and a blocked owner can change it from a computer. Allow up to 15 minutes for it to take effect; some things that are already open can continue longer.